The source-management skill in Anthropic's Enterprise Search plugin ranks sources differently for document queries and for factual or policy queries. For "Where's the doc for...", the order is cloud storage (primary doc storage), wiki or knowledge base, email, chat, then task tracker. For "What's our policy on...", the order is wiki or knowledge base (official documentation), cloud storage, email, then chat. Both orders serve to weight results, not to skip sources.